**Does Claude Fable 5.1 take every effort value, and when would I leave the default?**

It accepts all five values of `output_config.effort` in the Messages API: `low`, `medium`, `high`, `xhigh` and `max`. The default is `high`, and that is where to start.

Go up to `xhigh` or `max` for your most capability-sensitive agentic and coding work. Go down to `medium` or `low` for routine or latency-sensitive work, but only after your evals show that Claude Fable 5.1 keeps its quality at the lower level. At `high` and above, give the request a large `max_tokens`, because that limit is a hard cap on thinking and response text combined.